**Worked example: one launch through the Product Legal plugin**

Product Legal, a Claude marketplace plugin, is listed as doing four things: flagging upcoming launches that need legal review before anyone asks, reviewing launches against the user's risk calibration, checking marketing copy for claims needing substantiation, and answering "is this a problem?" questions in minutes. Risk calibration here means the user's own standard for weighing risk. This illustration follows a product counsel using three of the plugin's skills on one launch.

**The launch.** A product team has a release ready, and counsel types "can we ship this". That phrase is a trigger for launch-review, as are "review this launch" and "legal review for [feature]". The skill runs a full review against counsel's framework and risk calibration.

**The finding.** Suppose one feature in the release raises an issue too large for a line item in the review. Counsel turns to feature-risk-assessment, which exists for this situation. It takes a single feature or product area and produces a deeper, structured analysis of what could go wrong, how likely it is and how bad it would be.

**The announcement.** Draft copy for the release arrives next. Counsel pastes it in and writes "check these claims", which triggers marketing-claims-review; "review this marketing copy" or "can we say this" would do the same. The skill goes through the copy for claims that need to be substantiated, reframed or cut.